**Claude installed a package for me yesterday, so why is it gone in today's cloud session?**

*I asked Claude to install a linter during a Claude Code cloud session and it worked fine. I figured it would stay installed from then on.*

Installs made in the middle of a session don't carry over to other sessions. Asking Claude to install a package mid-session is allowed, and it suits a one-off need, but your next session starts without that package.

For a package that isn't pre-installed and that you want in every session, put the install command in the cloud environment's setup script. That is a Bash script that runs when a new cloud session starts, before Claude Code launches, and it is the standard way to add packages to the environment.